"Design Future State" is the third step in the analysis framework of the process-optimization skill, part of Anthropic's Operations plugin. It gives Claude five instructions for the improved process: eliminate unnecessary steps, automate where possible, reduce handoffs, parallelize independent steps, and add checkpoints. The last instruction reads "Add checkpoints (not gates)", so checkpoints are called for and gates are not.